An architecture firm's project browser pulls documents from a Model Context Protocol (MCP) server and sends them to Claude. Text notes go through fine, but an unusual drawing format makes the script throw before the message is even built.

The exception is `UnsupportedMCPValueError`, raised by the Anthropic TypeScript SDK's MCP helpers in `@anthropic-ai/sdk/helpers/beta/mcp`. Two helpers throw it: `mcpMessages()`, which converts MCP prompt messages, and `mcpResourceToContent()`, which converts a resource into message content. They throw when the Claude API doesn't support a value, for example a resource link or an unsupported MIME type.

`mcpResourceToFile()` behaves differently and accepts any MIME type. If the goal for the drawing is an upload, the developer can use it with a connected MCP client:

```typescript
const fileResource = await mcpClient.readResource({ uri: drawingUri });
await anthropic.files.upload({ file: mcpResourceToFile(fileResource) });
```

`drawingUri` holds the resource's URI, and `anthropic` is the SDK client.